Nadia maintains the payments repository and wants work done in it counted toward her team's costs, without asking each engineer to edit personal configuration.

The Claude Code setting `attributionProject` names the group under which a Claude apps gateway logs a developer's spend. It can be set at any settings level, so she commits it in `.claude/settings.json`:

```json
{
  "attributionProject": "payments"
}
```

This repository file applies once the developer trusts the folder.

The value must be spelled as the identity provider sends it, letter case included, so `Payments` is wrong when the provider sends `payments`. Where Microsoft Entra ID sends group Object IDs, the value is the group's Object ID.

Her admin must also have set `billing_group_tag` on the gateway, and both gateway replicas and developers' machines need Claude Code v2.1.327 or later.